**"Validate tool calls" is on in our Inference hooks settings, yet Claude's tools run without our server hearing about them. What am I missing?**

Most likely **Enforce verdicts** is off. In Claude Enterprise's Inference hooks, **Validate tool calls** sends the tool calls in each of Claude's responses to your AI security server and holds them until a verdict arrives, so they wait before running. It's on by default in a new configuration, but it has no effect while **Enforce verdicts** is off.

There's a second dependency: it works only while **Check prompts and tool calls** is on. With that switch off, **Validate tool calls** displays as off and can't be changed. After changing these settings, allow about a minute for the update to reach every Anthropic server.